The microsoft-ads-action-plan skill belongs to Microsoft Ads Optimizer, a Claude marketplace plugin from Automations.app. Starting from a Microsoft Ads audit, it produces a prioritized roadmap for optimizing Bing pay-per-click (PPC) campaigns. The roadmap includes evidence, owners, proposed tests and check dates.